# An onboarding conversation about incognito chats on Claude Enterprise

A new employee and a colleague are looking at Claude together on their company's Enterprise plan.

**New employee:** I clicked the ghost icon and now my chat has a black border. What did I turn on?

**Colleague:** That's an incognito chat. It's a temporary conversation, so it isn't saved to your chat history or to Claude's memory, and it isn't used for training.

**New employee:** So it disappears completely once I'm done?

**Colleague:** It won't be in your history, but it is still retained. On Team and Enterprise plans, incognito chats are kept for 30 days for safety, or longer if the organization's data retention policy calls for it.

**New employee:** The outline Claude just wrote is good. Can I switch this to a regular chat and keep it?

**Colleague:** No. After an incognito chat starts, it can't be converted to a regular chat or saved to your history. Save the outline now, before you click the "x" in the upper right corner, because a closed incognito chat can't be reopened.

**New employee:** Could I ask Claude tomorrow to search my past conversations for it?

**Colleague:** That won't work. Claude doesn't pull information from incognito chats when it searches previous conversations.

**New employee:** Then what should I have done if I only wanted to skip memory?

**Colleague:** Open the "+" menu and turn off "Memory" before you send the first message. Claude won't use or add to memory in that chat, yet the chat stays in your history, and Claude can find it when searching past chats from your other conversations.